**Sharing a customized /org-planning skill**

A customized /org-planning skill in Claude Cowork, adapted from the Human Resources plugin, carries three things: your anonymization rules, your segment thresholds, and your action-plan format. Sharing it with teammates lets HRBPs (HR business partners) across the organization produce the same shape of engagement survey brief. Leaders then see consistent readouts whether the survey ran in Lattice, CultureAmp, or a Google Form.